**How do I fix "Can't check this email's label"?**

*Claude for Outlook shows this on received mail. What now?*

It appears under sensitivity label blocking on Enterprise plans, when Claude for Outlook could not read the email's Microsoft Purview sensitivity label or could not load your organization's list of blocked labels. Start by selecting "Try again" and completing the Microsoft sign-in. Should the screen say "This Outlook client doesn't support Microsoft Graph sign-in", update Outlook or switch to Outlook on the web. In other cases, ask your admin to check Microsoft Graph consent, which a Microsoft 365 admin must grant for email labels to be checked. Email in a shared or delegated mailbox also shows this message, since Claude for Outlook does not support those mailboxes.